Tomás, a freelance developer, wants his coding assistant to talk to a client's ticketing system. He finds a ready-made integration listed on Anthropic's site and assumes the listing means someone has checked its code for security holes.

That assumption goes too far. Anthropic does review connectors against its listing criteria before they appear in the Anthropic Directory at https://claude.ai/directory. It does not, however, security-audit or manage any Model Context Protocol (MCP) server, listed or not. For Claude Code users, Anthropic encourages two routes: write your own MCP server, or use one from a provider you trust. Tomás should therefore decide based on whether he trusts the provider behind the integration, or build the server himself.